**Briefing: What Section 9.4.6, Planned Interim Analyses, Expects**

An interim analysis is a statistical look at trial data before the final analysis. The FDA clinical protocol template shipped with the clinical-trial-protocol skill in Anthropic's anthropics/healthcare repository covers it in Section 9.4.6. Writers supply content there if it applies and otherwise note it as not-applicable.

*Scope and roles.* The protocol describes the types of interim analyses and halting guidelines (if any) being proposed, along with their timing. It says who performs the statistical analysis and who reviews it, whether those people are unblinded, and how the blinding will be preserved.

*Advance specification.* To the extent possible, the criteria that would prompt an interim review of safety data, efficacy data and trial futility are set out beforehand. When interim results could lead to an adjusted sample size, the protocol discusses the statistical algorithm to be used in evaluating them.

*Level of detail.* Statistical rules that halt enrollment into all or a portion of the study, for example for safety or futility, are described together with their operating characteristics. For formal interim analyses the template asks for "unambiguous and complete instructions so that an independent statistician could perform the analyses."

*Monitoring and consequences.* The protocol states how endpoints will be monitored, how frequently, and the specific definitions of the proposed halting guidelines. If an interim analysis is being done, its impact on the final efficacy analyses is discussed, particularly its impact on Type I error (a false positive finding).

*Consistency.* The content should agree with Section 7, Study Intervention Discontinuation and Participant Discontinuation/Withdrawal.